# Flag or Stdin? A Field-by-Field Map for File Contents in `ant`

Anthropic's `ant` CLI can fill a Claude API request field from a local file through an `@path` reference. Whether the reference belongs in a flag or in a stdin body depends on the field.

| Command | Field | Put the `@path` in | Sends the path as text |
|---|---|---|---|
| `ant beta:agents create` | `system` | stdin body | `--system` |
| `ant beta:sessions create` | the agent's `system` | `--agent` flag | `agent.system` in a stdin body |
| `ant beta:memory-stores:memories` | content | stdin body | `--content` |
| `ant messages create` | a document's `data` | `--message` flag | not applicable |

The pattern behind the rows: structured flag values and stdin bodies resolve references, plain scalar flags are unreliable, and stdin fails for some nullable strings nested in an object.

Row one, with the prompt on stdin:

```sh
ant beta:agents create --name "Researcher" --model '{id: claude-sonnet-5-6}' <<'YAML'
system: "@./prompts/researcher.txt"
YAML
```

Row two needs the object as a flag: `--agent '{type: agent_with_overrides, id: ..., system: "@./prompt.txt"}'`. Row three follows row one: the memory's content field is set in a stdin body so that the file's contents are loaded.

Row four, pulling text out of a scanned PDF:

```sh
ant messages create --model claude-opus-5-6 --max-tokens 1024 \
  --message '{role: user, content: [
    {type: document, source: {type: base64, media_type: application/pdf, data: "@./scan.pdf"}},
    {type: text, text: "Extract the text from this scanned document."}
  ]}' \
  --transform 'content.#(type=="text").text' -r
```

The `--transform` path filters on `type=="text"` because a response from `claude-opus-5-6` can begin with a thinking block.